# Questions about sizing and overflow in Claude for Manufacturing artifacts

These answers describe the house style that the Claude for Manufacturing plugin sets for its HTML artifacts in `shared/artifact-style.md`.

**How wide is a page?**
The `.page` container has `max-width: 900px`. It is centred by `margin: 0 auto` and padded with `2rem 1.5rem`.

**What separates one block of content from the next?**
The container is a flex column with `gap: 1.25rem`, and panels stack using that gap, not margin. A panel is the bordered card that holds content: `--paper-raised` on top of `--paper`, with `1px solid var(--line)`, `border-radius: 4px` and `1.5rem` of padding.

**What happens when a table is too wide?**
It receives its own `overflow-x: auto` wrapper. The guide's aim is that the page never scrolls sideways.

**How is the floor schematic sized?**
The floor schematic, which redraws the plant's floor, is a single inline SVG built in code with its numbers baked in. It runs at `width: 100%`, also inside an `overflow-x: auto` wrapper, and its `viewBox` comes from the layout's `Aspect`. The file `reference/floor-schematic.md` in the daily-production-report skill holds its rules and states.

**How large is the number in a stat tile?**
A stat tile presents the one number that matters. Its `.stat-figure` element is set at `--text-3xl`, which the guide's design tokens define as `2.25rem`, in `--font-mono` with `tabular-nums`. Below it come a `.stat-label` and a `.stat-context` line. In the guide's sample the figure is "412 / 447", the label is "Work orders joined", and the context reads "35 unmatched, all inside a known export window gap." The guide credits that last line with making the tile useful, because a number on its own is not an answer.